A recipe app moved its meal suggester to structured outputs, the Claude API feature that has Claude respond according to a schema. The developer defined two fields: a recipe ID, and a "notes" field that accepts any text and is shown straight to the user. The team now believes that the suggester is a non-promptable offering, because every response has a fixed shape.

The shape doesn't settle it. An open text field in a structured outputs schema isn't a limit, and a non-promptable offering needs limits that the product enforces on what end customers can send, what they can see, or both.

The guardrail works when Claude returns values that your code looks up. Here the recipe ID qualifies and the notes field doesn't. The developer can drop that field, or replace it with IDs that point to tips the app's editors wrote and stored.